**When a fast mode request to Claude Opus 5.6 fails**

Asking for fast mode where it isn't offered produces an error on Claude Opus 5.6. This is one of the changes that can break code written for Claude Opus 5.5. A migration should begin by confirming whether fast mode is available for the planned Claude Opus 5.6 requests, and then revise the ones that request it. Those requests are identified by the setting `speed: "fast"`.